**Opus 5.5 has been our safety net behind Opus 5.6 for declined requests. I was going to leave that line alone when the primary becomes Fable 5.2. Fine?**

That line needs to change. A fallback model is the one that re-runs a request the primary model declined, and Claude Fable 5.2 has its own set of permitted fallback targets. When you migrate from Claude Opus 5.6, replace a fallback named `claude-opus-5-5` with one of those permitted targets.

```python
model = "claude-opus-5-6"  # Before
model = "claude-fable-5-2"  # After
```

Make both edits together. If you set an explicit `fallbacks` list, it should name only Claude Fable 5.2's permitted targets.